**Sometimes both answers in my Claude app's head-to-head test are junk, or basically equal. Should the judge still have to choose one?**

No. A pairwise judge, meaning a model that reads an input plus two candidate outputs and picks the better, should not be forced to name a winner. Give it two additional answers:

- `tie`, for when neither candidate is better
- `both_bad`, for when neither is acceptable

While you're editing the setup, check how candidates get their labels. Which output is A and which is B should be randomized on every case, not fixed for the whole run. If your baseline always sits in slot A, change that along with adding the two extra verdicts.